# Decision guide: what to change when the Claude Code binary will not start

A different installer is a tempting response to a Claude Code binary that refuses to run. The error text shows what actually needs to change.

**`Illegal instruction` from `claude` or the installer.** The native binary relies on CPU instructions that the processor lacks, through either an architecture mismatch or a missing instruction set. Skip the alternative install methods, since they fetch the identical native binary and fix neither cause.

**`dyld: Symbol not found`, `dyld: cannot load`, or `Abort trap: 6` during a macOS install.** These mean the binary is incompatible with the macOS version or the hardware. A missing symbol tied to `libicucore`, or a rejected load command such as `load command 0x80000034 is unknown`, points to a macOS release that is too old. Claude Code needs macOS 13.0 or later, which About This Mac in the Apple menu confirms. Update macOS; Homebrew delivers the same binary and will not help.

**`cannot execute binary file: Exec format error` in WSL.** The distribution runs on WSL1, whose loader cannot handle the binary's changed program headers (a known regression, GitHub issue #38788). Choose one of two paths.

- If you can move to WSL2, take the cleanest fix and convert the distribution from PowerShell:

```powershell
wsl --set-version <DistroName> 2
```

- If you must remain on WSL1, launch the binary through the dynamic linker. Put this function in `~/.bashrc` inside WSL, changing the path if your home directory differs, then run `source ~/.bashrc` and try `claude` again:

```bash
claude() {
  /lib64/ld-linux-x86-64.so.2 "$(readlink -f "$HOME/.local/bin/claude")" "$@"
}
```